To work with files on a computer or with other applications, a user still needed the Claude desktop app as of August 12, 2026, even though the browser side panel had become a Claude Cowork session. Mobile devices and Chromium browsers other than Chrome were also not yet supported on that date by Anthropic's extension, Claude in Chrome.